A state ID is the unique identifier of one UI state instance in the UI State and Components Specification for the email-agent demo (anthropics/claude-agent-sdk-demos repository). UI state is persistent, structured application data, and sample IDs are "financial_dashboard" and "task_board:session123". Along with its ID, each instance holds a data object that is strongly typed and conforms to the type of its template, the TypeScript definition for that kind of state.